Deploy is the fourth step in the enterprise lifecycle of an Agent Skill, a directory containing `SKILL.md` and any bundled files for Claude. The Skill is uploaded through the Skills API (`/v1/skills`) for workspace-wide access. The organization also documents it in an internal registry, recording the Skill's purpose, its owner, and its version.